**Q: Once my Linux bot is inside a Zoom meeting, what is the call sequence for getting at raw audio and video?**

The Meeting SDK Bot (Linux) guide in the partner-built Zoom plugin (anthropics/knowledge-work-plugins) starts when the `onMeetingStatusChanged` callback reports `MEETING_STATUS_INMEETING`. The bot gets an `IMeetingRecordingController` and checks it for null, checks permission with `CanStartRawRecording()`, calls `StartRawRecording()`, and then subscribes to raw audio and video. It stops if either call returns anything other than `SDKERR_SUCCESS`. With logging removed, the sample reads:

```cpp
void onMeetingStatusChanged(MeetingStatus status, int iResult) {
    if (status == MEETING_STATUS_INMEETING) {
        IMeetingRecordingController* recordCtrl = 
            meetingService->GetMeetingRecordingController();
        if (!recordCtrl) {
            return;
        }

        SDKError canRecord = recordCtrl->CanStartRawRecording();
        if (canRecord != SDKERR_SUCCESS) {
            return;
        }

        SDKError err = recordCtrl->StartRawRecording();
        if (err != SDKERR_SUCCESS) {
            return;
        }

        subscribeToRawMedia();
    }
}
```

`subscribeToRawMedia()` is the guide's helper that subscribes to the audio and video streams.